**Lifetime of a `subscriptions/listen` subscription**

A `subscriptions/listen` subscription in the Model Context Protocol (MCP) is long-lived and has no natural completion result. SEP-2575 (Final, created 2025-06-18) lists three ways it ends. The client can cancel it explicitly, by closing the SSE stream on HTTP or sending `notifications/cancelled` on STDIO. The underlying connection can close through an HTTP timeout, a TCP disconnect or a STDIO process exit. The server can also tear it down, for example at shutdown. The SEP is a historical record, and the current MCP specification is authoritative.